Instructions are the second level of progressive disclosure in Agent Skills, the scheme by which agents bring in detail only as a task needs it. This level is the full `SKILL.md` body, the Markdown content that follows the YAML frontmatter. An agent loads it when the skill is activated, not at startup. The recommended size for this level is under 5000 tokens.